`VideoQuality.Video_360P` is the standard quality level in the Zoom Video SDK for Web, with the numeric enum value 2. The video-rendering guide in the Zoom plugin, a partner-built Claude plugin in Anthropic's `knowledge-work-plugins` repository, marks it as the recommended default. The guide's basic examples pass it to `attachVideo()` both for the user's own video and for remote participants.

```javascript
const element = await stream.attachVideo(userId, VideoQuality.Video_360P);
```